**Helpers that report, wait and get dismissed**

Three helper agents each pause for some seconds, tell the lead that they are done, and then stay blocked for more instructions, so the lead is the one that ends them. Reporting uses the custom tool `send_message`, and blocking uses `wait_for_message`. On the lead's side, the order is spawning, a `get_status` check during the helpers' work, collection of the reports by `wait_for_message`, and a `kill_subagents` call covering all three. This flow, configured for Claude Opus 4.8 (`claude-opus-4-8`) on the Anthropic Python SDK, is the Claude Cookbook's async subagents demo.